**I was looking at 3D Terrain Design for Games on the Claude marketplace, and I think it bundles two things, one of which talks to an outside address. Have I got that right?**

You have. The marketplace listing for 3D Terrain Design for Games, a plugin that supplies the landscape of a named real place for Unity, Unreal Engine or Godot, shows two included components. The first is Pagespool for 3D Terrain, and it is the one that connects to api.pagespool.com. The second carries the identifier `3d-terrain-design-for-games`, and its description covers when it should be used, such as when someone needs the landscape, terrain or heightmap of a real place for a game.